**What the "no longer shows" message is about**

The Security posture page message "This control's attestation has a comment that this page no longer shows for your organization" in claude.ai is tied to data-handling settings. Because of such settings, some organizations cannot save comments. A comment that was saved before the settings applied remains stored with its attestation, and the page hides it. The message asks you to contact your Anthropic account team before you clear the attestation.